When an agreement ends, a license might be withdrawn, or a paid-up license might continue. Neither result is wrong in itself, so the useful question is whether the drafting reflects what the parties intended. IP allocation can also conflict between a main agreement and a related statement of work, order form or side letter, and such conflicts should be flagged. Anthropic's claude-for-legal repository sets out both checks in the cross-clause consistency step of its `/ip-clause-review` skill.